A Workload Identity Federation token with the `workspace:developer` scope is the credential a workload uses for Enterprise Frontier Safeguards (EFS) onboarding calls on Claude Platform. Those are the user profile and eligibility list calls that onboard a customer. Federation tokens also have their own way of choosing a workspace for Messages API requests: if the federation rule covers more than one workspace, set `workspace_id` in the federation token exchange. A request through the wrong workspace can succeed without EFS.